An internal response SLA for data subject access requests (DSARs) should not be committed to until the regulatory deadlines for each regime in the company's footprint have been researched and primary sources cited, according to Anthropic's privacy-legal plugin. Alongside that SLA go four other entries: a rough monthly count, who handles requests, how the requester's identity is confirmed, and a list of every place user data lives, for example prod DB, analytics, support tickets and backups. These fields make up "DSAR process" in the plugin's practice profile template, from the claude-for-legal repository.